Going back to an earlier page of Workspace members in the Claude API requires naming an object and asking for what directly precedes it. With the List Workspace Members endpoint (`GET /v1/organizations/workspaces/{workspace_id}/members`), the object's ID acts as the pagination cursor, and the results returned are the page that sits just ahead of that object in the list. The optional query parameter used for this backward step is `before_id`.